**Claude Desktop 7.37095.0 and 2.42304.0: items brought to devices that migrated earlier**

Claude Desktop 7.37095.0 brought designs and slide decks to devices that had migrated to the Enterprise Admin Console on an earlier release. Until such a device starts that release or a later one, the designs and decks stay on the device but aren't listed. Claude Desktop 2.42304.0 brought optional organization plugins from a marketplace at the same repository or URL as before. Both catch-ups happen only if the console's **Automatically import earlier third-party sessions** switch is on.